# Design note: what occupies context in Claude Code

The context window is the space that holds what Claude can consider in a session. Several Claude Code changes from the first week of February 2026 governed what went into it and in what form.

**Large documents.** Version 2.1.30 (February 3, 2026) stopped inlining large PDFs on an `@` mention. Any PDF above 10 pages came back as a lightweight reference. To make the content reachable, the release added a `pages` parameter to the Read tool, so that a value such as `pages: "1-5"` read just that range of the PDF.

**Skill descriptions.** Claude Code limits skill descriptions with a character budget. In 2.1.32 (February 5, 2026) the budget began scaling with the context window and was set at 2% of context. A larger window meant a larger budget, and users with such windows could see more descriptions before truncation occurred.

**Conversation history.** The message selector gained a "Summarize from here" entry in 2.1.32. It allowed partial summarization, meaning that a user could summarize a portion of the conversation and not all of it.

**Memories.** Also in 2.1.32, the release that made Claude Opus 4.6 available, Claude Code began having Claude record and recall memories automatically during its work.

These four mechanisms differ in what triggers them. The PDF reference, the 2% budget and memory handling were automatic. A page range was a parameter on a Read tool call, and "Summarize from here" was a choice the user made in the message selector.